Back from a week on a building site, a construction project manager faces hundreds of unread messages and needs a meeting with three busy colleagues. He would like help, but he worries about a reply reaching a subcontractor before he has read it.

Claude for Outlook, part of Anthropic's Claude for Microsoft 365, triages an inbox in one prompt, drafts replies, and finds time across calendars. He can ask Claude what needs his attention, get replies drafted for a few quick wins, and have it look for a slot that suits the group.

It does not send on its own. Drafts and calendar invites open in Outlook's native compose form, the app's own form for writing a message, and wait for him to click send. The reply to the subcontractor and the meeting invite both stay unsent until he does so.